**Q: In my eval runner for a Claude app, some successful cases come back without a field I need, like `usage`. Should I fill in zero so that the run keeps going?**

Don't fill in a default. When a required field is missing on a case that succeeded, the runner should fail loud: raise an error and leave the row unwritten. The runner is the script that runs your app on each input and records the results, so whatever it writes will be read as a measurement. A substituted zero hides the underlying problem, which might be a mismatched field name or a failed lookup, and later surfaces as a `cost_usd` of `$0.00` that looks like data. Raising at the point of failure shows you the bug immediately.